**Deciding whether, which, and in what order mods run**

An administrator who wants to govern mods (plugins that execute code in Claude Code) has three decisions available: whether they run on users' machines, which ones are permitted, and the order they take. All three are made in Claude Code managed settings, delivered from the claude.ai admin console, via MDM, or as a file. For watching other mods or refusing their actions, the tool is a mod that the organization itself installs.